**I have to review these before they go out. Does the earnings command in anthropics/financial-services come with its own checklist covering citations and fresh data?**

It does. The earnings command in the equity-research plugin of Anthropic's anthropics/financial-services repository ends with a quality checklist to be met before delivery. The earnings data must come from the latest quarter and not be stale. Each beat or miss against consensus must be quantified with specific numbers. All charts, 8-12 in total, must be embedded. The sources section needs clickable hyperlinks, and every figure and table needs a source citation. Guidance changes must be clearly documented, and the rating and price target must be stated upfront. A last item sets the length at 8-12 pages and 3,000-5,000 words.